**LiteLLM keepalive option for Claude streams: name, value, location?**

*Someone mentioned it in a meeting and I didn't write it down.*

The name is `sse_keepalive_ping_interval_seconds`, the value is `15`, and it belongs under `litellm_settings` in the configuration file of a LiteLLM proxy:

```yaml
litellm_settings:
  sse_keepalive_ping_interval_seconds: 15
```

The setting addresses a specific gap. While Claude thinks, the Claude API keeps the stream open with events that carry no text. LiteLLM's OpenAI-format routes, such as `/chat/completions`, drop those empty events, so a long stretch of thinking can cause a timeout. If you can't edit the proxy's configuration, there are two alternatives, and either avoids the problem without this setting: raise your client's timeout, or use LiteLLM's `/v1/messages` route.